**HTTP proxy handling in Claude Code's fast mode availability check**

An HTTP proxy configured for Claude Code is used by the fast mode availability check, the request to `api.anthropic.com` that Claude Code makes before offering fast mode (faster responses at higher cost) on the Anthropic API. This differs from `ANTHROPIC_BASE_URL`, which the check doesn't follow. Because the proxy carries the request, a network block fails the check only where `api.anthropic.com` can't be reached even through the proxy.